A mobile developer, Farid, is chasing a crash that has happened many times, and he wants to compare individual occurrences with their stack traces. In Sentry, an issue is a group of events. The `sentry-api` skill reference in Anthropic's claude-tag-plugins repository lists the endpoint that returns the events in that group:

```
GET /api/0/organizations/{org}/issues/{issue_id}/events/?full=true&statsPeriod=24h
```

`full=true` includes stack traces in the list, which is what Farid needs. `sample=true` returns the events in pseudo-random order. `query` filters within the group, and the other parameters are `environment`, `statsPeriod`, `cursor` and `per_page`.

When one occurrence is enough, three paths under the same issue each return a single event:

```
GET /api/0/organizations/{org}/issues/{issue_id}/events/latest/
GET /api/0/organizations/{org}/issues/{issue_id}/events/oldest/
GET /api/0/organizations/{org}/issues/{issue_id}/events/recommended/
```